**Feature list for Claude Models on Google Cloud (Google managed), with conditions**

Claude Models on Google Cloud (Google managed) supports the Messages API, prompt caching, thinking, citations, structured outputs and tool use. Supported tools include the Bash, browser use, computer use, memory, text editor and web search tools. Two further features come with conditions: Resumable Messages is in beta, and fast mode works on supported models. For anything else, the feature's own documentation page states whether this offering supports it.